A freelance developer is setting up a gateway for a small accounting practice. He needs somewhere to put each service's credential, and he also wants callers to present an extra secret header.

He is working from the Claude Tag Custom Gateway sample in the GitHub repository anthropics/claude-tag-wif-gateway-sample, which keeps no secrets in its config. The config names environment variables, and the downstream credentials come from those variables, never from values in the file.

The sample contains no manual secret comparison, because all its claim comparisons happen on signature-verified data through the JWT library. His extra header would introduce one. The README advises comparing any added shared-secret check, such as an extra header, with `hmac.compare_digest` and not with `==`.